**Where do I see the MCP servers configured on a Claude Managed Agent, and what does an entry look like?**

Retrieve the agent with Get Agent, the beta Claude API endpoint `GET /v1/agents/{agent_id}`, and read the `mcp_servers` array. MCP stands for Model Context Protocol. The documented sample response lists one server:

```json
{
  "mcp_servers": [
    {
      "name": "example-mcp",
      "type": "url",
      "url": "https://example-server.modelcontextprotocol.io/sse"
    }
  ]
}
```

That entry has three keys. The `name` is `"example-mcp"`, the `type` is `"url"`, and `url` gives the server's address. The array is a top-level field of the agent object, separate from `tools` and `skills`, so look for servers there and not inside the tools list.